`--append-system-prompt-file` and `--system-prompt-file` are Claude Code command-line flags that work in interactive mode. The documentation was clarified on this point with version 2.1.69 (March 5, 2026); until then it had described both flags as print mode only. The release listed the item as an improvement to the documentation.